**Designing one Python codebase meant to call Claude on any cloud. Can upload-once, reference-by-ID be the shared way we handle documents?**

Not across all of them. The Claude Files API is not available on Amazon Bedrock or Google Vertex AI. On those two platforms you can't upload a file with `client.files.upload()` and then reference it by `file_id`, so a content block like this one can't be used there:

```python
{"type": "document", "source": {"type": "file", "file_id": uploaded.id}}
```

The Files API being out of beta (no beta header, Python SDK 0.124.0 or later) doesn't alter that platform limit. Keep the upload-and-reference logic in a code path of its own, and make sure that your Bedrock and Vertex AI paths don't depend on stored file IDs.